# Porting an executor from computer use to browser use

Teams that already run Claude's computer use tool can keep much of their batch handling when they adopt the browser use tool (`browser_toolset_20260801`), in which Claude calls member tools such as `left_click` and `read_page` against a browser that the application runs. The tool is stable on the Claude API and isn't currently available in Claude Managed Agents.

**What carries over.** A batch action is a turn with several member calls, for instance a click, some typing and a key press. It looks like parallel tool use in the response, yet the calls run one after another in the given order. Every `tool_use` still needs a `tool_result` in the next `user` message.

**Two batch differences.**

- *Halt text.* After the first failure, whose result holds your error description, every remaining call is answered with `is_error: true` and exactly `Not executed: an earlier action in this turn failed.`
- *Successful result content.* `new_tab`, `switch_tab`, `close_tab` and `list_tabs` return exactly one `browser_state` block, with neither text nor image. Other members may add a `browser_state` block beside their text or image.

**Locations.** Computer use works through screenshots and coordinates alone. Browser members that act on a location receive a `target` object in one of two shapes:

```json
{ "type": "coordinate", "x": 412, "y": 96 }
```

```json
{ "type": "ref", "ref": "ref_2" }
```

The first is a `CoordinateTarget` with integer `x` and `y`. The second is a `RefTarget`, naming an element that `read_page` or `find` returned.

**Coordinate origin.** No desktop or window frame exists in this coordinate space. The origin is the top left of the rendered page, and the units are the pixels of a full-viewport `screenshot`. The toolset declares no display dimensions. On supported models such as `claude-opus-5-5`, Claude infers the viewport size from your screenshots, so they should all share one size.